"Write a spring bouquet description" says the prompt template, and it is October. A florist's developer spots the mistake just after his Rust script has submitted prompts for the whole autumn range to Claude in one bulk job, and he wants to call the job off.

The job is a batch in the Message Batches API on Claude Platform, and it can take up to 24 hours. The Anthropic Rust SDK cancels it with `cancel`, which takes the batch's id. No separate object is needed, because the `client.messages().batches()` handle that creates batches, retrieves them and reads their results also cancels them:

```rust
let batches = client.messages().batches();
let batch = batches.create(requests).await?;
println!("Created {}", batch.id);

// The template was wrong:
batches.cancel(&batch.id).await?;
```

From a later run of the script, he passes the id that he stored at creation.